A list such as "contacts Sam researched but never sent" is something a manager may want to keep and act on in Common Room. Claude offers to turn it into a segment. Each segment holds a single record type, so contacts and organizations are never mixed, and `entityType` is set to `contact` or `organization`. After paging through with the cursor to gather every `recordId`, Claude calls `commonroom_create_segment` without a filter, names the segment after the report and window, and loads records through `commonroom_update_object` in batches of at most 100. This workflow is part of the Common Room plugin's manager-report skill.